**What's a sensible way to trial Claude in Chrome with a small group before everyone gets it?**

For a Team or Enterprise organization, the pilot has five steps. First, enable the Claude in Chrome extension at the organization level. Second, configure a restrictive allowlist, the list of sites Claude is permitted to access, and keep it to specific, trusted sites. Third, use your IT controls to limit which employees can install the extension. Fourth, share the help article "Use Claude in Chrome safely" with your pilot users, since it covers risks and best practices. Finally, gather feedback from the group and expand access over time.